Hillclimbing, as defined in the playbook of Anthropic's forward deployed engineering (FDE) team, is the iterative process of refining agent instructions to improve task performance on a benchmark until it meets the acceptance criteria. A typical iteration has four steps. The team runs the full set, ideally with several trials per case; reads the traces; clusters the failures; and patches the primitives, meaning the system prompt, tools or skills. It then reruns the full set to confirm the improvement and check that nothing else regressed.